**Thinking works alongside tools**

Thinking, Claude's reasoning ahead of an answer, can be combined with tool use in the Claude API. In the resulting tool loop, the application has blocks that it must send back to Claude. The rule for assistant turns is to return each one exactly as it came, including its `thinking` blocks and any `redacted_thinking` blocks. A thinking block with empty text is still valid when it has a signature, so it goes back like any other block.